Mock interviews in a career-coaching app run for twenty or more exchanges over one cached system prompt. The Go developer turned on cache troubleshooting for the opening message by sending a null, then copied the same line into the loop, so no request ever refers to the one before it.

Cache diagnostics in the Claude Go SDK are requested through the `Diagnostics` field, sent on every turn. The null belongs only to the first turn. Each later turn takes the ID of the previous response, so the loop must keep that response:

```go
// first turn; param is github.com/anthropics/anthropic-sdk-go/v2/packages/param
Diagnostics: anthropic.DiagnosticsParam{PreviousMessageID: param.Null[string]()},

// later turns
Diagnostics: anthropic.DiagnosticsParam{PreviousMessageID: anthropic.String(previous.ID)},
```

In this code, `previous` is the response from the turn just before, and `anthropic.String` wraps its `ID`. An empty `anthropic.DiagnosticsParam{}` is no substitute on any turn, because it sends nothing.